The Craft.io MCP server, which links Claude to the Craft.io product management platform over the Model Context Protocol (MCP), has tools for feedback portals. The Claude marketplace listing includes the following:

```
list_feedback_portals
get_portal_categories
get_portal_companies
get_portal_custom_fields
get_portal_forms
get_portal_importances
```

Five of these six share the `get_portal_` prefix, and the other is `list_feedback_portals`.